**A colleague told me to "go get an admin credential" for the IP allowlist API. Where from? I don't know whether it matters which Claude product we're on.**

It matters, because the credential for this beta Admin API feature (header `anthropic-beta: admin-ip-allowlist-2026-10-22`) depends on the type of organization whose list you'll manage.

A Claude Console organization uses Admin API credentials: an access token, a suitable personal or service account key, or a Console Admin API key for reading, and an access token for replacing the list. An individual Console account has to set up an organization first.

A Claude Enterprise organization uses an Enterprise Admin API key. The primary owner creates it in claude.ai, inside the organization concerned, and the key reaches that organization's list only.